**Support reply: "I cancelled Claude Max. What happens to my API app?"**

Hi Tomás,

Your app can keep using the Claude API credits that your Max plan already delivered to your linked Claude Console organization. Credits you have received stay usable until their expiry date, which is listed under **Promotional credits** on the Console Billing page. The same rule applies after a refund or a downgrade to a plan that isn't eligible, such as Pro. New credits stop once the plan ends.

You also asked whether overage could land on your subscription. It can't. API usage is never charged to a Claude Max, Ultra, or Team plan. When an organization has no included credits and no purchased credits, its requests stop. An active subscriber would see them resume with the next monthly credit, but your plan won't send another one after it ends. Organizations invoiced through Anthropic sales work differently: their usage beyond the credits is billed as usual.

Once the balance is exhausted, your app's requests will return this text:

```text
Your credit balance is too low to access the Anthropic API. Please go to Plans & Billing to upgrade or purchase credits.
```

To avoid an interruption, open `platform.claude.com/spending/billing` before the included credits expire or run out. You have two options there. You can purchase credits, which requests draw on after the included ones are spent. You can also turn on auto-reload, which adds credits to the purchased balance when that balance reaches the threshold you set.